**The flow directory as home for hand-built pages**

The flow directory (`.claude/hillclimb/<flow>/` in the layout that the `claude-api` skill's built-in adapter reads) holds any page written in addition to the builder's `report.html`. Such a page is one self-contained static `.html` file with a name of its own, and the script that generates it sits next to it. The name `report.html` is never used for it, since the builder's report stays the deliverable. If the inputs review comes before anything else, create the directory at that point.